**Q: My understanding is that all three groups read the same primary source by default when Claude differentiates a social studies lesson with the k12-lesson-differentiation skill. Is that correct?**

Yes. Rule R6 in the social studies reference of Anthropic's `k12-lesson-differentiation` skill says to use the same primary source or sources across the below, at and above tiers by default. One adjustment is allowed, and it carries a condition. Source complexity may be changed for the Below tier, for example by giving those students an annotated excerpt instead of the full document, but only if the core analytical task is fully preserved. An excerpt that removed part of the analysis students are meant to do would not meet that condition.